**Q: Studying Claude's server tools and making flash cards. What goes on the data handling card for web fetch?**

Write two statuses, because they differ. For zero data retention (ZDR), the web fetch tool is eligible. For HIPAA, it is not eligible. Both statuses apply to `/v1/messages` requests that use the `web_fetch` tool.

The ZDR side needs two caveats. Restrictions apply to Covered Models, and versions `web_fetch_20260209` and later are not eligible for Legacy ZDR or EFS ZDR by default. The reason is dynamic filtering, where Claude runs code to filter fetched content before it enters the context window. Setting `"allowed_callers": ["direct"]` on the tool turns that filtering off. Website publishers might also retain fetched URLs and request metadata under their own policies.